`propagation.TraceContext{}.Inject` writes the active OpenTelemetry span's trace context into a carrier, and `propagation.HeaderCarrier(req.Header)` makes a request's headers that carrier. Use the pair when calling the Claude API from Go without the Anthropic SDK, whether over raw HTTP or through another client, so that API spans connect to your trace.

```go
propagation.TraceContext{}.Inject(ctx, propagation.HeaderCarrier(req.Header))
```